Months ago, a developer of a tenant-maintenance chatbot on Claude Fable 5.2 silenced some 400 errors by telling the API to discard reasoning that no longer matched the history. The setting is still in place, and a teammate asks whether it can stay.

That setting is `prefix_mismatch_behavior`, which controls what happens when a `thinking` block comes back after earlier turns were edited. Its default is `"error"`, which returns a 400 error. The value `"drop_block"`, used with the `thinking-binding-controls-2026-08-01` beta header, drops the affected blocks and continues without that reasoning. It is a stopgap for the period while history edits get fixed, because dropping blocks can raise output tokens. Fix the edits, then return to `"error"` if a mismatch can only mean a bug. In production, monitor the 400 errors or the `input_transformations` entries.